A developer at a garden center franchise checks once, at install time, that her reporting connector can reach Claude Platform's Compliance API, and then stores "available" forever. A colleague asks what the connector does if someone later flips the feature off.

That case needs handling at runtime. When an administrator turns the Compliance API off, each of its endpoints returns the same 400 `invalid_request_error` as before it was first enabled: "Compliance API is not enabled for this organization". The key stays valid throughout, so replacing it changes nothing. The API has to be enabled again and the request resent.

One exception matters if the connector also serves a linked Claude Console organization with Enterprise Frontier Safeguards. Certain endpoints keep working for such an organization while the Compliance API is off for its parent, so "parent is off" does not mean that every call from it fails.